Months ago Fatima, a curriculum designer, gave up on having Claude build a whole course sequence because the results hit a ceiling. She settled into a routine of smaller tasks. Now a newer version of her usual model has appeared, and she is inclined to ignore it.

A new Claude model, including a newer version of the one already in use, is a reason to revisit that routine, because each new model brings its own strengths. Fatima can retry more ambitious tasks, such as the course sequence, that hit a ceiling before. She can also spend a few minutes running her go-to tasks across models. While doing so, she checks whether the more capable model gives the same results at lower effort, the setting in the model menu for how hard the model works, since that might make those tasks cheaper.